# Symptom lookup table for Claude Fable 5.2 agents

Anthropic's prompting patterns specific to Claude Fable 5.2 and Claude Mythos 5.2 span ten topics: effort, early stopping, approvals, code ownership, progress updates, subagents, caution that builds up, prompts and harnesses designed for earlier models, final reports, and refusals. The way in is to begin from the behavior you observe. This table pairs six observations on Claude Fable 5.2 with the remedy or topic that addresses each.

| What you observe | What addresses it |
|---|---|
| A coding agent copies existing code, or reports problems and leaves them in place | Say who owns the code |
| Long agentic turns look silent | Keep users informed during long turns |
| Sessions start more subagents (helper agents) than the task needs | Set expectations for subagents |
| Agents request approvals they don't need, or hold routine work | Keep caution from piling up |
| Users read final reports or handoffs after long tasks | Make reports easy to follow |
| A request returns `stop_reason: "refusal"` | Safeguard refusals |

**Before you apply a remedy.** Several of Anthropic's patterns involve adding system prompt text, revising a tool description, or deleting lines from the system prompt or from the notes and rules that agents carry. Ship all such edits to new conversations only. Claude Fable 5.2 applies a prefix check to requests, and a request that fails it receives a 400 error. Resuming a stored conversation after `system`, `tools`, or an earlier message has changed can trigger that failure.

Suppose you add a code-ownership paragraph to your system prompt on Monday. Conversations opened after the edit can use the new prompt. A conversation saved on Friday should resume with the system prompt it was started with.